PR Review Toolkit, a plugin of review agents in Anthropic's `claude-plugins-official` repository, has a six-step recommended workflow in its README:

1. Write code, then run code-reviewer.
2. Fix issues, then run silent-failure-hunter if error handling is involved.
3. Add tests, then run pr-test-analyzer.
4. Document the code, then run comment-analyzer.
5. Once review passes, run code-simplifier for polish.
6. Create the pull request.